**Q: Can I just `rm` things in `~/.claude/` by hand? What's off limits?**

You can delete Claude Code's application-data paths under `~/.claude/` yourself, such as `projects/` or `history.jsonl`, though many of them cost you a feature's saved data. Don't delete these three, which hold your account details, preferences, and installed plugins:

- `~/.claude.json`
- `~/.claude/settings.json`
- `~/.claude/plugins/`

Also leave the state files to keep inside `~/.claude/`: `.credentials.json` holds your login credentials, `agent-memory/` holds subagent memory, and `jobs/` and `daemon/` hold background session state. Because of these exceptions, remove specific paths and not the whole directory.